The **Block requests that mint new credentials** checkbox on a Claude Tag Google Cloud connection treats Google services in two ways while it is selected. Requests to a list of services that deal in credentials are refused entirely. On other services, tool calls to Google's Model Context Protocol (MCP) endpoints aren't checked. If Claude's work needs one of the refused services, the admin clears the checkbox, and IAM grants alone then control what Claude can do.